**I see fast mode missing from some Claude latency comparisons, marked "not tried". What decides that?**

Cost, mostly. In a sweep over Claude model, effort and thinking settings, fast mode becomes a fourth axis when any one of these holds:

1. The cost limit per task has room for it.
2. The user asked what fast mode buys.
3. It is paired with savings, a smaller model for example, that could keep total cost per task inside the limit.

When the first two don't apply and no pairing looks promising, it isn't measured. The options table still lists it, as "not tried: above your cost limit", alongside its price from the Fast Mode documentation.